Error-handling code that compares message strings can break when a message is reworded, and Compliance API messages might be reworded over time. Pasting a message into a runbook is reasonable, since the text is stable enough for that purpose. Program logic should rest on what the API contract covers instead, which is the pair made of the HTTP status code and the `type` value inside the `error` object, written `error.type`.